**Troubleshooting tool calls: which Claude Academy lesson matches the symptom**

These entries are for developers whose applications give Claude tools through the Messages API. Each one pairs a symptom with a lesson from the Claude Academy course "Tool use with the Messages API".

**Symptom: Claude does not choose the tool you built.**
Open "Creating tools that Claude picks". It is the first of the two lessons in the part of the course named "Reliable calls".

**Symptom: you keep rejecting your own tool calls.**
Go to "Strict tool use: Stop rejecting your own calls". This is the second lesson under "Reliable calls", and it completes that part of the course.

**Symptom: work that involves tool calls takes too long.**
The matching lesson is "Parallel tool calling: Cut the latency", where parallel tool calling is presented as a means of lowering latency. It opens the part called "Parallel and streamed tool calls".

**Symptom: the loading spinner in the interface appears frozen.**
Read "Streaming tool calls: No more frozen spinners". The course treats streaming tool calls as the way to avoid stuck spinners, and it places this lesson directly after the one on parallel calls.

The last two symptoms both involve waiting, and the course gives each its own lesson within the same part. Latency is paired with parallel tool calling, while the frozen spinner is paired with streaming. The first two symptoms are both matters of reliability, one about tool selection and one about rejected calls.